**Q: What does the Sort order number on a tier do? I figured a higher number means higher priority.**

Lower numbers go first. In Claude for government, **Sort order** is a field on the seat tier form, and it sets that tier's place in the order in which tiers with a seat limit take new members. The tier with the lowest number comes first.

For example, if two tiers both have seat limits and one has a sort order of 1 while the other has 2, the tier numbered 1 comes ahead of the tier numbered 2 in taking new members. The ordering concerns tiers with a seat limit; self-managed tiers, the ones your organization creates, have no seat limit unless one is set.